**Our SEP got bumped from the MCP Core Maintainer meeting. Does its date in the queue reset?**

It depends on why it was bumped. Each entry in the Model Context Protocol (MCP) SEP review queue has a readiness date. A proposal deferred only because the meeting agenda was full keeps that date. A proposal returned for substantive revision receives a new readiness date when it is resubmitted.

The date matters for agenda order. Proposals ready for formal review come before pre-reviews, roadmap-aligned ones lead within each group, and among proposals with the same roadmap alignment the oldest readiness date goes first.